**How an ip-legal practice profile improves after setup**

The ip-legal plugin in Anthropic's claude-for-legal repository keeps a practice profile, a plain text file describing how a particular IP practice works. The plugin's cold-start-interview skill writes that file, and it does not try to get every detail right on the first day. When a user answers briefly, the skill permits Claude a single follow-up question and then tells it not to drill, on the grounds that the point can be raised later when it comes up in a real review.

After writing the profile, the skill has Claude close with a note headed "Your practice profile learns." The note says the profile gets better as the plugins are used, and it describes several ways this happens. If a skill produces output that feels off, the cause is usually a position that needs tuning, and the output will say which one. Users can change a position in ordinary language, for example by saying "update my playbook to prefer X" or "change my approval threshold to Y", and the relevant skill writes the change.

Renewals have their own feedback signal. According to the note, an agent called `ip-renewal-watcher` monitors the portfolio register, the file that holds the practice's registrations, and flags upcoming renewal deadlines against the user's cadence. The note advises treating a missed flag as a gap in the register that should be closed.

The note ends with a claim about effort and payoff: "Ten minutes of setup gets you a working profile. A month of use gets you one that reads like you wrote it yourself."